**Is there a "stream = true" flag I have to set on the params builder when calling claude-opus-5-6 from Java? And why do I keep seeing an `L` after the token number?**

The request below sets no such flag. In the Anthropic Java SDK, you build a `MessageCreateParams` object and get a stream by passing it to `client.messages().createStreaming(params)`.

```java
MessageCreateParams params = MessageCreateParams.builder()
    .model("claude-opus-5-6")
    .maxTokens(64000L)
    .addUserMessage("Write a haiku")
    .build();

try (StreamResponse<RawMessageStreamEvent> streamResponse = client.messages().createStreaming(params)) {
    streamResponse.stream()
        .flatMap(event -> event.contentBlockDelta().stream())
        .flatMap(deltaEvent -> deltaEvent.delta().text().stream())
        .forEach(textDelta -> System.out.print(textDelta.text()));
}
```

The `L` is Java's suffix for a `long` literal, and `maxTokens` is given as a `long` here: `64000L`. The builder needs just three settings in this example, namely the model, the token limit and one user message.